Both kinds of cache write cost more than ordinary input, while reads cost far less, on the legacy Sonnet model whose base input price is $3 / MTok (million tokens). The 1-hour write is the most expensive at $6 / MTok, the 5-minute write follows at $3.75 / MTok, and a read comes to $0.30 / MTok, or 10% of base input. Those are the prompt caching rates of Claude Sonnet 4.6; other Claude models can have a different read percentage.